**Two placement limits on `search_result` blocks**

The `search_result` block, available in the Claude Messages API on every Claude model, packages your own content with a source and title so that Claude can cite it. It has two hard limits. Inside the block, the `content` array holds text blocks only; images and other media are unsupported. Outside the block, it must sit on the user side: directly in a user message or within a tool result. An assistant message that contains one is rejected. Managed Agents is narrower and accepts the block only in tool results.

```json
{
  "role": "user",
  "content": [
    {
      "type": "search_result",
      "source": "https://docs.company.com/setup",
      "title": "Setup Guide",
      "content": [{ "type": "text", "text": "Install the agent on each host." }]
    },
    { "type": "text", "text": "How do I set up the agent?" }
  ]
}
```